**Is `model` required when pulling a rate limit report?**

*And is there a version scoped to one workspace? Python, Claude Admin API.*

It's optional. The rate limit reports have two optional filters, `model` and `group_type`. There are two reports, one on the organization accessor and one for a single workspace, which takes the workspace's `wrkspc_` ID:

```python
client.beta.organization.rate_limits.list(model="claude-opus-5-6")
client.beta.organization.workspaces.rate_limits.list("wrkspc_...")
```

The first line filters to `claude-opus-5-6`, and the second passes no filter at all. Both lists support pagination, so page through them as you would any other Admin API list endpoint rather than assuming that one response holds everything.